Priya builds internal software for a bike shop and rides with its weekend club. Before connecting her fitness account to Claude, she wants to know exactly which operations the connection exposes, since a short marketing line does not tell her enough.

The Strava listing in the Claude marketplace on claude.com answers this with a list under the heading "Tools". It names eight tools:

```
health
get_athlete_profile
list_activities
get_athlete_zones
get_activity_streams
get_activity_performance
get_club_info
get_gear
```

Six of the eight names begin with `get_`, one begins with `list_` (`list_activities`), and one is simply `health`. Two refer to the athlete (`get_athlete_profile` and `get_athlete_zones`), two refer to an activity (`get_activity_streams` and `get_activity_performance`), and the remaining `get_` tools are `get_club_info` and `get_gear`. With that list in hand, Priya can decide whether to follow the listing's "Add to Claude" link.